**Before I start building: can any organization read Claude Academy enrollments through the Admin API?**

No, there are two limits. First, `GET /v1/organizations/academy/enrollments` serves Claude Enterprise organizations only. A key that belongs to another type of organization gets a 400 error with the message `this endpoint is not supported for this organization type`, which you fix by using a key from a Claude Enterprise organization.

Second, the endpoint isn't available to an organization that has HIPAA readiness enabled. Those requests get a 404, and no solution exists for that case. The same 404 also comes back when the key is for a parent organization, so check both causes if you see it.